`door`, in a Claude Code mod's `session.append` hook, is the kind of stored row the hook is filtered to. When the built-in guard `sec-default@builtin` loads, a user's mod's hooks on these three don't run by default:

- `session.append{door=attachment}`: the row for a message Claude Code adds for Claude
- `session.append{door=hook-context}`: the row for context from a settings hook
- `session.append{door=compaction}`: the rows for a compaction's summary and boundary

By default these rows also don't reach a user's `session.append` hook that has no `door` filter, and `/plugin` displays no note about that.